**As an org owner limited to Compliance API scopes, which boxes do I tick to learn who attested?** *The primary owner is away, so the audit scope isn't an option for my Claude Enterprise key this week.*

Select two scopes together: `read:compliance_user_data` and `read:compliance_org_data`. An Enterprise Admin API key that lacks `read:org_audit` needs both of them to read who made a Security posture attestation, and one without the other doesn't do it. Both are Compliance API scopes, so an organization owner can select them on a key for their own organization. Two limits remain. The key reads the attester only where the endpoint returns that information for the organization, and Compliance API scopes work only while the Compliance API is on.